**Where a conversation lives in the Chat SDK × Claude Managed Agents quickstart**

The quickstart in `managed-agents/chat-sdk` of the anthropics/claude-quickstarts repository puts a research analyst in a browser chat window. Vercel's Chat SDK supplies the chat surface through its web adapter, and Claude Managed Agents runs the agent server-side in one persistent session per conversation.

One identifier ties the two together. Each browser conversation is a DM on a durable thread whose ID has this form:

```
web:{userId}:{conversationId}
```

The `conversationId` half is a Managed Agents session ID, verbatim. The page creates the session first (`POST /api/sessions` → `sessions.create()`) and gives the returned ID to `useChat` as its `threadId`. The bridge, the server code between the chat handler and Managed Agents, recovers the session ID with `adapters.web.decodeThreadId`, so no mapping table exists.

The Managed Agents API therefore serves as the entire conversation store. `sessions.list({ agent_id })` produces the sidebar, filtering server-side and leaving out archived sessions by default. Opening an old chat calls `sessions.events.list()`, and `src/sessions.ts` turns its `user.message` and `agent.message` events back into bubbles. A follow-up in a replayed chat works because the session retains all research context server-side.

The app's own server keeps no conversations. `createMemoryState()` in `src/bot.ts` contains only Chat SDK internals, namely message dedup and locks, and `persistMessageHistory: false` prevents the adapter from caching message bodies there. The live transcript sits in the browser and the durable one in the session.

The design carries a risk that the quickstart calls out: an ID supplied by the browser must never be trusted. It ends up as an API path parameter, and the server's Anthropic credentials can see every session in the workspace, including those of other agents.